**Q: I'm planning our bootstrap for Claude Managed Agents on Amazon Bedrock. Can the Anthropic Terraform provider stand up the project and the IAM roles too, so it's all one tool?**

Those two pieces fall outside what it does. With `platform = "bedrock"`, the Anthropic Terraform provider doesn't create IAM roles, and it doesn't create Amazon Bedrock projects. Plan to set them up some other way.

There is a related trap. The provider takes the project named in `workspace_id` (either `default` or an ID starting with `proj_`) without checking that it exists. A missing project shows up later: a run that reads or deletes a resource stops with `Cannot tell whether the resource exists`, and the resource stays in state. Confirm the project ID yourself before you put it in the provider block.